A student inherits a teammate's dotfiles, and afterwards Claude Code can't open any web page. He has already run `/status`: `Organization configuration` doesn't list `HIPAA`, and `Organization policy` reports no failed policy that names web fetch.

Two other switches can turn off WebFetch, the tool Claude uses to read pages. The first is a deny rule in a settings file:

```json
{
  "permissions": {
    "deny": ["WebFetch"]
  }
}
```

The second is the variable `CLAUDE_CODE_DISABLE_WEB_FETCH` set to `1`.

If he finds the rule, he removes it. If he finds the variable, he unsets it and starts a new session. A rule that lives in managed settings, where an organization applies rules to its members, is different: he has to ask his administrator to remove it. In his case the borrowed shell profile exported the variable.